**Is `resume_reason` only on successful results?**

*I assumed the TypeScript Agent SDK puts `resume_reason` on the success result and nowhere else. Correct?*

No, it appears more widely. `resume_reason` marks a turn that continues one a restart interrupted under `CLAUDE_CODE_RESUME_INTERRUPTED_TURN`, and Claude Code sets it on two kinds of frame (the messages your app receives for a turn).

The first is the continued turn's result. Both the success arm and the error arm get it, whether or not the result carries `user_message_uuid`, the echoed `uuid` of the message the turn is answering.

The second is the continued turn's reply frames, but only those that carry `user_message_uuid`. For replies the two fields go together, while for results `resume_reason` doesn't depend on the echo. The field requires Agent SDK v0.3.268 or later.